**`--add-dir` directories and inline MCP trust**

An `--add-dir` directory can hold its own `.claude/agents/` files, and those files may define inline MCP servers in their `mcpServers` field. If the directory lies outside your trusted workspace's repository, it needs its own trust entry before Claude Code loads those servers. The agent files in it don't inherit your workspace's trust. Before v2.1.238, Claude Code loaded such servers without a trust check.